A freelance inventor who plans to sell a gardening tool abroad worries that a search limited to one country would miss earlier filings elsewhere. Before relying on any search tool, he wants to know how much of the world's patent record it draws on.

For Clerq MCP, a plugin in the Claude marketplace that connects language models to Clerq's semantic patent search engine, the listing gives two figures. Clerq's patent corpus, the collection of patents its engine searches, covers over 169M patents, and those patents span over 60 patent jurisdictions. Both numbers are stated as lower bounds ("over"), and both come from the Clerq MCP listing itself. For the inventor, the relevant point is that the collection described is multi-jurisdictional and not confined to a single patent office.